A conversation stuck on the Claude API 400 `Invalid signature in thinking block` can be rescued once without losing its text or tool calls. The error follows edited history on Claude Fable 5.2, Mythos 5.2, Opus 5.6 and Sonnet 5.6, and on Claude Fable 5.1, Mythos 5.1, Opus 5.5, Sonnet 5.5 and Haiku 5.5 with preserved thinking. Check first for `role: "system"` messages or consecutive messages with one role: if either exists, remove all thinking blocks. If not, remove the named block and those that follow. Resending the trimmed history completes what is called strip-and-retry.